**`permissions.denyInsteadOfPrompting` in Claude Code**

`permissions.denyInsteadOfPrompting`, when set to `true` in user or managed settings, makes Claude Code deny calls that would wait on a permission prompt. The result is that an unattended session keeps working. It differs from `dontAsk`: that is a permission mode of its own, while this key operates alongside whichever permission mode the session is in.

```json
{
  "permissions": {
    "denyInsteadOfPrompting": true
  }
}
```